**Why the same number of Claude messages can use different amounts**

Two sessions with an equal number of messages can draw differently on a Claude plan. One might be a long, complex conversation and the other a short, simple exchange. They might rely on different features, run on different Claude models, or use a different effort level setting. Conversation length and complexity, features, model choice and effort level are all among the factors that affect consumption of Claude's usage limit.